**Decision guide: should this data go into this AI tool?**

In Claude Academy's AI Fluency for Small Businesses course, Delegation means deciding upfront what is right to hand off to AI. The decision covers the task, the tool, and the data, along with what should stay with you. The questions below apply that idea to a business owner who is about to share a file.

**Is this the right task?** Decide whether the job is worth handing to AI at all. Some work may be better kept with you, and recognizing that is part of Delegation.

**What does the tool do with my inputs?** AI brings new privacy considerations, because some tools use what you enter to train future models. The course teaches evaluating AI tools by their data handling policies for this reason, so read the policy before you share anything.

**How sensitive is the data?** Match the tool to the task. The rule is proportional: the higher the sensitivity of the data, the stricter the privacy settings need to be.

| Situation | What to do |
|---|---|
| You don't know how the tool handles inputs | Evaluate its data handling policy first |
| The data is higher in sensitivity | Use stricter privacy settings |
| Part of the data should stay with you | Leave that part out of what you hand off |
| Something has already gone wrong | Delete the conversation and request data deletion |

**What if I get it wrong?** The course's advice for that case is to act fast. It names two actions, and both are part of the response: delete the conversation, and request deletion of the data.